**AWS SigV4 signing for Stream Events on Claude Platform on AWS**

AWS SigV4 signing authenticates the curl example for the beta Managed Agents Stream Events endpoint on Claude Platform on AWS, in place of a bearer API key. The `--aws-sigv4` option names the region and `aws-external-anthropic`, `--user` supplies the access key id and secret access key, and `x-amz-security-token` carries the session token.

```bash
curl https://aws-external-anthropic.$AWS_REGION.api.aws/v1/sessions/$SESSION_ID/events/stream \
    -H 'anthropic-version: 2026-10-21' \
    -H 'anthropic-beta: managed-agents-2026-04-01' \
    --aws-sigv4 "aws:amz:$AWS_REGION:aws-external-anthropic" \
    --user "$AWS_ACCESS_KEY_ID:$AWS_SECRET_ACCESS_KEY" \
    -H "x-amz-security-token: $AWS_SESSION_TOKEN" \
    -H "anthropic-workspace-id: $ANTHROPIC_AWS_WORKSPACE_ID"
```